Whether a user needs custom email HTML made ready for Poptin or only wants design and copy drafts on their own, the same Claude marketplace plugin covers the job. The listing puts it this way: "Prepare custom HTML for Poptin, or use the pack for standalone design and copy drafts." That plugin is Email Design & Copy - Automations.app.